**Why no calendar event exists yet after Claude's first response**

After `claude-opus-5-6` answers a scheduling request with a call to `create_calendar_event`, nothing has been added to any calendar. The response supplies the tool name and arguments only. Because the tool was defined by the developer in the Claude API request's `tools` array, the developer's own code must execute it, for instance by calling a calendar API, and send back what happened. The marker for this waiting state is the response's `stop_reason`, which reads `tool_use`.